**Claude Code 2.1.335 by operating system**

Claude Code, Anthropic's agentic coding tool, installs on macOS, Linux and Windows. Version 2.1.335 brought each system different changes.

| System | Area | Change in 2.1.335 |
|---|---|---|
| Linux | Commands | `/desktop` and `claude --desktop` were added on Linux desktops. |
| Linux | Sign-in | With no display, `/login` offers a way to finish signing in to an organization's gateway through its identity provider. |
| Windows | Managed settings | `disableWindowsBashCommandSplit` was added. |
| Windows | VS Code shortcuts | Alt+Y focuses Claude, and Shift+Alt+Y opens a new tab. |
| macOS | Computer use | Newer safety rules apply, and a dialog appears before it is turned on. |

The gateway sign-in through `/login` also serves users connected over SSH.

On Windows, the managed setting has conditions. On Pro and Max, the value `true` keeps Bash commands in one argument for tools matching command lines, long commands may fail, and the changelog lists it for v2.1.319 or later. The VS Code shortcuts moved because Windows takes Ctrl+Esc and Ctrl+Shift+Esc. In the same release, the extension renamed its "Edit automatically" mode to "Accept edits", the name used in Desktop and the terminal.

The macOS changes add restrictions. Under the newer rules for computer use, more actions are refused and more apps have less access. Turning on computer use in `/mcp` now asks first in a dialog with its warnings, though people who already have it on are not asked.